**What happens to 23:59:59 in a Claude API cost query**

Ending a cost range at 23:59:59 has the same effect as ending it at the midnight that follows, because a timestamp in the final second of any minute is moved up to the beginning of the next minute. A range start written that way shifts in the same manner. This adjustment applies to the `ending_at` and `starting_at` parameters of `GET /v1/organizations/analytics/cost`, the beta Get Cost By Dimension endpoint of the Claude API.